Eligibility statements for a Claude feature come with a scope, namely the endpoints they cover. For citations, which return the document text supporting Claude's claims, there are two such statements: eligible for zero data retention (ZDR), with restrictions applying to Covered Models, and eligible for HIPAA readiness. Both are scoped to a single path, the Messages API endpoint `/v1/messages`, and nothing else appears in the list of applicable endpoints.